The Apache License, Version 2.0 is the license that covers contributions to anthropics/anthropic-cli, the GitHub repository of the `ant` Claude Platform CLI. The repository's `CONTRIBUTING.md` states: "By contributing to this repository, you agree that your contributions are licensed under the Apache License, Version 2.0". It refers readers to the `LICENSE` file in the repository.